Liam leads a mobile team whose developers keep many unrelated repositories side by side. Claude keeps opening files from neighbouring projects, and people have resorted to typing "stay in this repo" at the start of each session.

Claude Desktop on 3P (third-party) has a managed boolean for this, available since version 1.46388.1:

```json
{ "blockReadsOutsideWorkingDirectories": true }
```

Claude's file tools then refuse most reads outside the Code session's folder and any folders listed in `allowedWorkspaceFolders`, in every mode. Shell commands are only partly limited.

Liam should expect three gaps. Users can re-open folders, even home, in their Claude Code settings. Git configuration stays readable, and it can hold credentials. Finally, Claude Code managed settings usually win over this key unless they set `parentSettingsBehavior: merge`.